**Different mistakes, identical response**

An expired JWT, a mismatched issuer and a subject that doesn't fit the federation rule all look the same to a client using Workload Identity Federation on Claude Platform. Parsing the response body won't separate them, since Anthropic deliberately leaves the cause out: a distinguishable error would let a caller probe how a rule is configured. Developers read the cause in the Claude Console's authentication history instead. What the client receives is HTTP `401`, error type `authentication_error`, with the fixed text `Authentication failed`.